**Ticking organizations and seeing nothing update**

A tenant administrator who oversees several agencies in Claude for Government opens the tenant portal's **Analytics** page to see daily usage for three of them. He picks the organizations, but the numbers don't move, and the other tables he remembers have vanished.

Release 2026.12.16.1 reworked this page. The organization selector began taking effect only when the administrator clicks **Apply**, and it stopped selecting all of a billing account's organizations in one step. The page also changed to show one table at a time, chosen under **Group by**. In the same release it gained usage and estimated spend by member and by day, for ranges of up to 31 days.

He selects the three organizations, clicks **Apply**, and chooses the table that he wants under **Group by**. For member or daily figures, he keeps the range within 31 days.